With computer use enabled on the Claude API, Claude both observes a screen and acts on it. Observation comes from screenshots that Claude takes, and action comes from the mouse and keyboard commands that it issues. This Anthropic-provided tool is intended for tasks that involve a GUI (graphical user interface), a web app or some other visual interface.